**Troubleshooting: users cannot update Claude Desktop on a Mac**

*Symptom.* A new version of Claude Desktop for macOS is out, and a user reports being unable to update.

*First check.* Find out where `Claude.app` is installed. Claude Desktop can live in the user's own Applications folder or in the system Applications folder, and the location determines which permissions an update needs.

| Location | Folder type | What an update requires |
|---|---|---|
| `~/Applications` | User folder | No administrator privileges |
| `/Applications` | System folder | Administrator access, plus write permissions to `/Applications`, `Claude.app` and all contained files |

*If the app is in `/Applications`.* Confirm that the user has administrator access, then confirm each write permission. The requirement covers three things: the `/Applications` folder, the `Claude.app` bundle and every file contained in it. Being able to write to the folder alone does not meet the requirement, and write permissions without administrator access do not meet it either.

*If the app is in `~/Applications`.* A user can update this copy without administrator privileges, so a lack of administrator rights does not explain the problem.

*If several people share the Mac.* Take updating out of the users' hands. Disable auto-updates via enterprise policies, which are the organization's settings for the app, and manage updates centrally through the MDM (mobile device management) solution. Central management of Claude Desktop installations and updates is available to administrators on Team or Enterprise plans.